**Q: New Smart Reports template saved. Which event logs it?**

`claude_insights_report_template_created`. Claude's Compliance API records this activity when an organization admin saves a new Smart Reports template, which is something reports can be started from. A Smart Report is an aggregate analysis of the organization's usage over a date range.

The activity identifies the new template with the required field `template_id`, whose values look like "itpl_01HX...". That prefix differs from the one on report IDs, which look like "insr_01HX...". To list only these creation events, filter the activity feed by type:

```
GET /v1/compliance/activities?activity_types[]=claude_insights_report_template_created
```